**Q: A colleague mentioned there's a Relativity plugin for Claude. What is it, and where do I get it?**

Relativity is a plugin listed in the Claude marketplace at claude.com/marketplace/plugins/relativity, where it is added with the "Add to Claude" link. The plugin works with RelativityOne, and its listing names four jobs: standing up matters, managing workspaces, governing access and analyzing usage. Relativity's tagline on the page reads "Organize Data. Discover the Truth. Act on It." Below that description, the marketplace page lists the plugin's tools by name, among them `relone_create_matter`, `relone_create_workspace` and `relone_add_user_to_group`.